**Putting text in a Plugin's version history**

The version history that claude.ai shows for a Plugin can include notes written at upload time. A Claude Enterprise organization that creates a Plugin through the Plugins API may attach as many as 5,000 characters of such text to the first version, or leave it off entirely. The text is kept with that version. In a Create Plugin request, `POST /v1/organizations/plugins`, the form field for it is `release_notes`.